**How to review Claude Code automation for versions 2.1.311 and 2.1.312**

Scripts, hooks, subagents and self-hosted runners were each touched by these two Claude Code releases. Work through the four steps below.

1. **Check anything that reads raw JSON output.** Version 2.1.311 changed `--output-format json` and `stream-json` to write DEL, C1 control and Unicode format characters inside strings as `\uXXXX` escapes. Parsed values are unchanged, so the difference shows only in the raw text.

2. **Count your prompt and agent hooks.** From 2.1.312, at most 24 of them run at a time in one session, and sub-agents count toward that number. Beyond those, at most 12 that have waited longer than their event's timeout may run. Look at short timeouts as well, because a `timeout` under 1 second is now counted as 1 second.

3. **Look for subagents that set `autoCompactWindow`.** Where `CLAUDE_CODE_AUTO_COMPACT_WINDOW` sets the auto-compact window, the subagent's value had no effect before 2.1.312. It now lowers that window. A larger value still can't raise it.

4. **Decide whether idle sessions on your runner should be held.** Version 2.1.311 added two options to `self-hosted-runner`, `--hold-idle-file` and `--max-hold-min`. They keep an idle session while your host reports processes that the session left running.